A product manager at a media company waits six weeks for a small feature to reach users. She has heard that Spotify does this far quicker and wants the actual figure, with its caveats, before she quotes it to her director.

The claim comes from Niklas Gustavsson, Spotify's Chief Architect and VP of Engineering, in the Office Hours interview with Anthropic's Boris Cherny. He said that a developer taking an idea and shipping it into production used to need weeks or months a few years earlier. After continued optimization, he said, "now it's an hour or something like that."

She should pass along his qualification too. Gustavsson said, "Not every idea ships in an hour," and that many ideas take lots of exploration before Spotify can ship them. What he stressed as important was the ability to get quick validation of an idea.